# Troubleshooting the Claude Code self-hosted runner through its logs

These entries apply to the self-hosted runner, which executes Claude Code cloud sessions on your Linux or macOS hosts. Self-hosted environments are in public beta on Team and Enterprise plans.

**`self-hosted-runner doctor` can't tail logs locally.** The command needs a log file, and none is set by default. Start the runner with `--log-file <path>` or `SELF_HOSTED_RUNNER_LOG_FILE`. Logs still go to stdout and stderr and are mirrored to the file, which is created with `0600` permissions.

**You want debug logging.** Pass `--log-level debug` on the command line. The level accepts `info`, the default, or `debug`, and no environment variable sets it.

**A session failed and the runner now refuses sessions.** One cause involves the snapshot of the host config directory that the runner takes at startup to seed sessions. In `disk` mode, the default for `--host-config-snapshot` (v2.1.271 or later), the copy sits in a runner-owned directory under `--base-dir`, and every file is verified against an in-memory digest at each session start. A modified file produces this symptom, and the refusal lasts until you restart the runner.

**Sessions show a notice that they started without host config.** The snapshot is in `memory` mode and exceeds the 64 MiB heap cap. If you didn't select `memory`, look for a logged failure to write the disk snapshot, since the runner uses `memory` for that run in that case.

**A session didn't get nested model access.** `--nested-model-access` (v2.1.327 or later) lets a session's commands run `claude -p` as the session's owner. Search the logs for `nested model access NOT OPENED`, which the runner writes along with the reason.